**Seven skills and a connector to redocly.com**

Seven skills and a single connector to redocly.com come together in one plugin on the Claude marketplace. Two of the skill names begin with `recheck`: `recheck-config` and `recheck-lint`. Four begin with `redocly-`: `redocly-api-docs`, `redocly-authoring`, `redocly-cli` and `redocly-lint-rules`. The remaining skill is simply called `redocly`. The connector is named Redocly, and so is the plugin that holds all eight pieces.